On Monday morning, a recipe-publishing app starts failing whenever it uses photos uploaded before the weekend: those files return a `500` error. Over the weekend, the developer reconfigured the single-host, self-hosted Claude Managed Agents server to keep files in a cloud bucket instead of a local folder.

The cause is how the Files API, in preview on self-hosted servers, treats a change of file store. The file store holds file contents and is either a bucket or, for servers on one host, a directory. Files stay in their first store, so the older photos are still in the directory. Files in an earlier directory return a `500` error until the server is changed back to that directory.

To make those photos work again, the developer should keep the directory and set it as the store once more. An earlier bucket behaves differently: the server can still read one that it has access to.